`report()` is the log printer in the Claude Cookbook's scheduled repository reviewer recipe (Claude Agent SDK, Python). Its first line summarizes the run with `session=`, `subtype=`, `turns=`, `denials=`, `cost_usd=` and `tools_attempted=`. The cost shows four decimals, or `n/a` when `total_cost_usd` is `None`, and tool names are de-duplicated. A `VERDICT:` line follows, then one line per finding, limited to findings whose `id`, `file` and `summary` are all strings.

```python
cost = f"{outcome.total_cost_usd:.4f}" if outcome.total_cost_usd is not None else "n/a"
print(
    f"{label} session={outcome.session_id} subtype={outcome.subtype} "
    f"turns={outcome.num_turns} denials={outcome.denials} "
    f"cost_usd={cost} "
    f"tools_attempted={','.join(dict.fromkeys(outcome.tools_attempted)) or 'none'}"
)
```